Claude Desktop on third-party (3P), which sends inference through a provider the organization configures, has four web and browser features: the built-in browser, web search, Research and Claude in Chrome. Two carry conditions. On Amazon Bedrock deployments, and on gateways that do not forward Anthropic server tools, web search needs a web search provider configured first. Claude in Chrome works with 3P only in organizations managed from the Enterprise Admin Console.